# Review comments on a history helper that rewrites advisor blocks

The Python function below prepares an assistant turn, held as dictionaries, for the next Messages API request. The application uses the advisor tool (beta, `advisor-tool-2026-03-01`) so that its `claude-sonnet-5` executor can consult a stronger advisor model, and a setting lets operators move the advisor from `claude-opus-4-8` to `claude-opus-5-6` during a conversation.

```python
def prepare(blocks):
    for b in blocks:
        if b["type"] == "advisor_tool_result":
            b["content"]["text"] = b["content"]["text"][:200]
            print(b["content"]["stop_reason"])
    return blocks
```

**Comment 1: the advice is being edited.** An `advisor_tool_result` goes back to the API unmodified, whether plaintext or encrypted. It follows a `server_tool_use` block named `advisor`, and its `tool_use_id` equals that block's `id`. Return the full content as received; the server handles decryption for the executor.

**Comment 2: `text` won't always exist.** Only Claude Opus 4.8, Claude Opus 4.7, Claude Opus 4.6, Claude Sonnet 5 and Claude Sonnet 4.6 send the plaintext `advisor_result`. After a move to `claude-opus-5-6`, new results are `advisor_redacted_result`, so both kinds need handling. Changing the advisor also edits `tools`, so check the multi-turn rules before allowing it in a conversation that has thinking blocks.

**Comment 3: `stop_reason` is conditional.** Either variant includes it only if the tool definition has `max_tokens`. It then reports how the advisor's sub-call ended, usually `"end_turn"`, or `"max_tokens"` at the cap.

```python
def prepare(blocks):
    for b in blocks:
        if b["type"] == "advisor_tool_result":
            c = b["content"]
            if c["type"] == "advisor_result":
                print(c["text"][:200], c.get("stop_reason"))
            elif c["type"] == "advisor_redacted_result":
                print("encrypted advice", c.get("stop_reason"))
    return blocks
```